**I build integrations, and I understood from Vanta's Claude case study that it had already launched a public MCP server. Did I read that correctly?**

Not quite. At the time of that case study, the public server was still in development. What Vanta had successfully deployed was an internal prototype using the Model Context Protocol (MCP). That prototype instantly answers questions about failing controls and remediation steps, meaning the security controls that fail Vanta's compliance tests and how to fix them. Vanta was developing a public MCP server to extend those capabilities. The case study places this work with Claude and MCP among Vanta's forward-looking plans for compliance, following the remediation instructions feature that it had already delivered to customers.